A smart home company is building two features on `claude-opus-5-6` with online lookups. A wall tablet shows Claude's answers word for word. A weekly email blends Claude's findings with copy from the company's writers. The team asks whether either one may drop the source links.

The guidance for the web search tool on the Messages API treats the two differently. Output displayed directly to end users must include citations to the original source, so the tablet has to show them. The response supplies the material: each `web_search_result_location` citation has a `url`, a `title` and `cited_text`.

The email is a modified output, because reprocessing API output or combining it with your own material before display counts as modification. In that case, citations should be displayed as appropriate based on consultation with your legal team, so the email's format is a question for the company's lawyers.